# How to schedule a daily active-user export from the Claude Enterprise Analytics API

This procedure suits a Claude Enterprise organization that wants to copy daily engagement data, such as user activity and active-user summaries, from the Claude Enterprise Analytics API into its own warehouse.

1. **Set the backfill floor.** Begin the historical load no earlier than January 1, 2026. The API has nothing for earlier dates.

2. **Loop over days.** The engagement and adoption endpoints (user activity, summaries, projects, skills, connectors) give one per-day snapshot for the date requested, so plan the job around individual dates.

3. **Pick a run time in UTC.** Yesterday's data usually lands around 13:00–13:30 UTC. A job that runs at 06:00 UTC on March 10, 2026 will usually find March 8 as the latest day, two days back. A job that runs at 14:00 UTC on the same date will typically find March 9.

4. **Let the error steer the job.** Do not treat the clock as proof that data is ready, because an upstream pipeline can be late and freshness depends on the query. A request for an unavailable date fails with a 400 error that states the most recent available day. Load up to that day and try the missing one again later.

5. **Escalate long gaps.** Data that is still absent well after the normal lag usually means Anthropic's pipeline failed. Contact support if it stays missing.

6. **Label the metric correctly.** A person is active for a day when any one of three things happened: they sent at least one chat message in Claude, they had at least one local or remote Claude Code session tied to the Enterprise organization that included tool use or git activity, or they had at least one Cowork session with tool use or message activity.